Error 3008 from the Zoom Video SDK on Linux says the session needs a password (Session_Need_Password), and the next code, 3009, says the password was incorrect (Session_Password_Wrong). For a password-protected session, the troubleshooting guide in the Zoom plugin for Claude has the app assign the password on the session context, in the `sessionPassword` member:

```cpp
session_context.sessionPassword = "password";
```